**Worked example: planning a connector for a monthly sales report**

Suppose that an analyst needs a monthly sales report and is authorized to use three APIs that could supply the figures. A connector is the link between a report and the API that provides its data. Three skills in the API Connections - Automations.app plugin, made by Automations.app for the Claude marketplace, fit this planning work. The order below is one way to use them, not a required sequence.

**First, pick the API.** The analyst starts with `api-connector-selection`, which compares authorized APIs for a business reporting use case. Its product is a connector decision matrix. Here the matrix would set the three candidate APIs against access, resources, freshness, quotas and data-sharing rights.

**Next, design the sign-in.** With one API chosen, the analyst turns to `api-auth-method-mapping`. This skill designs least-privilege authentication, which limits the connector to the access that it needs. Its coverage includes API keys, bearer tokens, OAuth and vendor-specific methods, and it does the design without real secrets being shared.

**Then, plan for the credential.** The chosen method leaves the analyst with a credential to look after. The `api-credential-lifecycle` skill drafts a secure lifecycle plan for it, with five parts:

1. encrypted storage
2. expiration
3. rotation
4. disconnect
5. revocation verification

At the end, the analyst has three planning outputs for the sales report connector: a decision matrix, an authentication design and a draft credential lifecycle plan.